An architecture firm builds an hourly report of activity in its Claude organization. A scheduler starts a short-lived container at a set time, the container remembers nothing from earlier runs, and loading the same hour twice does no harm.

Window polling of the Compliance API's Activity Feed suits this job. In that pattern, each run queries `/v1/compliance/activities` for a time range, with `created_at.gte` as the lower bound and `created_at.lt` as the upper bound. It is the pattern to choose when three things hold: the pipeline runs on a fixed schedule, stateless workers are preferred, and replayed or overlapping windows are tolerable.

The firm meets all three. Its container works out the hour to fetch from the schedule, keeps `created_at.lt` at least 1 minute in the past, and deduplicates on the activity `id`. The alternative, cursor-driven reads, would need a durable place to keep a cursor between runs.